**Team channel or one-to-one DM in Claude Tag**

A team channel is the best place in Claude Tag (Claude in Slack) for shared work that the team should see and steer. A one-to-one DM is best for personal tasks on your own connections, or for data that shouldn't run through a shared channel connection. If more than one of these surfaces would do the job, pick a channel. Claude can draw on channel work in later threads, and teammates can find it, redirect it or build on it.